**Watching a bug channel with Claude Tag**

A bug-channel watch is standing work, meaning an ongoing instruction, in which Claude Tag watches a Slack channel and opens draft pull requests for anything it can reproduce. It suits teams whose reports arrive faster than they can triage them.

```text
@Claude when a bug report lands in this channel, try to reproduce it. If you can, open a draft PR and tag the area owner; if you can't, reply with what you tried.
```

Because the prompt has an if/can't branch, every report gets a reply, either a draft or a list of what was tried. The channel needs a code connection such as GitHub.